The team behind a factory-floor monitoring assistant keeps a calendar of expiry dates. Their engineer needs to know how long the tunnel proxy's certificate lasts, and would like it to match the 30-day cycle the team uses for its other services.

In MCP tunnels on Claude Platform (research preview), the `--cert-duration` flag sets the validity period of the server certificate, the one the proxy presents. Its default is `2160h`, which is 90 days. The flag exists on `setup init`, which generates the first server certificate, and on `setup renew-cert`, which issues a new one. For 30 days, the engineer passes `720h`:

```bash
docker compose run --rm setup renew-cert --output dir:/path --cert-duration 720h
```

Since both commands default to `2160h`, the shorter value should be passed to each of them to keep the lifetime consistent.